**Q: There are some questions my Claude for Legal skill simply shouldn't calculate an answer to. How do I build that in properly?**

Write the refusal into the skill as a hard gate. The contributing guide for anthropics/claude-for-legal says the decline pathway should be "a scaffold, not an escape hatch": when the right answer to some category of question is "I decline to compute," that answer gets baked into the skill itself.

The pattern the guide points to is the do-not-compute rule in `/deadlines`, a skill of the `legal-clinic` plugin. That rule has three qualities worth copying, in the guide's words: "stated plainly, non-overridable, owned by the skill."